A `v1/` directory is the first non-baseline variant of a Claude app eval, and creating it changes what the claude-api skill's report builder needs. From that moment `change.md`, `change.patch` and the before/after snapshot pairs matter. This holds whether the directory was added manually or by `/claude-api hillclimb`. Omitting the files produces no error: the report is still generated, and its Harness Changes panel is quietly left empty.